One finishing shop has quoted Dana a single price for the whole batch, and another says its tooling is built into the piece price. She runs sourcing for a furniture hardware maker and wonders whether to divide the first and enter zero for the second.

The supplier-quote-request skill in the Claude for Manufacturing plugin does neither, under its rule "Map, never normalise." A lot price is not a unit price. The skill's example quote, "$410 for 200", goes into the field `as_quoted`, and `unit_price` stays null. Dividing it would be the buyer's afternoon of normalising that the quote package's mandated bid format exists to remove.

Tooling folded into the piece price is recorded with a flag, not as a tooling price of zero:

```yaml
tooling_in_unit_price: true
```